**Flushing or extending a cached prompt on the Claude API**

Developers who want to flush a cached Claude prompt have no manual control for doing so. Removal happens on its own once the prefix has gone unused for at least 5 minutes, and any request that uses the cached content restarts the clock. Those with the opposite problem, gaps between requests that outlast 5 minutes, can choose a 1-hour lifetime. The prompt caching setting behind both durations is the cache TTL, the minimum lifetime of an entry, which defaults to 5 minutes.